**I assume there's a separate command for revising an investigation memo once I've drafted it with the Employment Counsel plugin. Which one is it?**

The command that drafted the memo also revises it. In the `employment-legal` plugin from Anthropic's claude-for-legal repository, the investigation-memo skill handles both the first draft of the privileged investigation memo and later updates. It takes the matter name as its argument:

```
/employment-legal:investigation-memo [matter name]
```

The first run for a matter drafts the memo from the investigation log. If a memo for that matter already exists, the identical invocation updates the existing memo. The bracketed `[matter name]` is a placeholder for the name of the matter under investigation.